**We raised the repeats per case in our Claude API eval and the summary score shot up, with almost no prompt change. Lucky break?**

Suspect the arithmetic first. An aggregate field can hide a mixup between a mean and a sum, or between per-rep and per-case counting (a rep being one repeated run of a case). Either mixup can produce a phantom breakthrough. Don't report the summary value as it stands. Go to the raw result rows, take the per-case `grade` values, and recompute the headline number yourself. If your figure disagrees with the aggregate field, check how that field combines reps and cases before anyone acts on the jump.